**Fields of an external key object in List External Keys**

In Anthropic's example response for the Claude API's beta List External Keys endpoint, the external key object in `data` has nine fields: `id`, `attachment`, `created_at`, `display_name`, `geo`, `provider_config`, `type`, `updated_at` and `user_profile_id`. Its `type` is `external_key`.

```json
{
  "id": "ekey_01SDCCSbTxrXDpWc1phhtcfK",
  "attachment": {
    "type": "attached"
  },
  "created_at": "2024-10-30T23:58:27.427722Z",
  "display_name": "prod-us-key",
  "geo": "us",
  "provider_config": {
    "kms_arn": "arn:aws:kms:us-east-1:111122223333:key/abcd1234-5678-90ab-cdef-000011112222",
    "type": "aws",
    "region": "us-east-1",
    "role_arn": "arn:aws:iam::111122223333:role/anthropic-cmek"
  },
  "type": "external_key",
  "updated_at": "2024-10-30T23:58:27.427722Z",
  "user_profile_id": "uprof_01SDCCSbTxrXDpWc1phhtcfK"
}
```